On macOS and Linux, writing the validation script for a Claude Code subagent's hook is not the last step, because the file also needs execute permission. Suppose you have set up the `db-reader` subagent and saved its Bash-checking script as `./scripts/validate-readonly-query.sh`. Grant that permission from the shell with `chmod +x`:

```bash
chmod +x ./scripts/validate-readonly-query.sh
```